To learn where it is running, the frontend of the Zoom plugin's Hello World Zoom App reads the `runningContext` field of its configuration response and shows it on the page:

```javascript
const context = configResponse.runningContext;
let html = `<div class="info"><strong>Running in:</strong> ${context}</div>`;
```

That response is returned when the Zoom Apps SDK is initialized with version `'0.16'` and the capabilities `shareApp`, `getMeetingContext`, `getUserContext` and `openUrl`. The initializing method is `sdk.config()`.